# Peer review: a proposal to share a Claude Cowork plugin

A sales team wants to share a plugin, a bundle of Claude Cowork skills, through its organization's private marketplace of company-approved plugins. The proposal reads:

> Skill name: meeting-prep
> Owner: the sales team
> Testing: evals passed at first release; small edits go out directly
> Review: none planned

**On the name.** "meeting-prep" is too generic. Other teams may have their own meeting-prep skills, and yours may collide with them in the organization's plugins directory. A specific name such as "sales-customer-renewal-prep" avoids the clash. The advice covers plugin names as well as skill names.

**On the owner.** A team is not a named person. Each shared plugin should have one owner, identified by name, who reviews changes, runs the evals after edits, and makes the call on updating or retiring the plugin. Please put one person on this line.

**On testing.** Passing evals once is not enough. Evals check the plugin against the cases you care about, and they should run before every publish, including after small edits. Treat that loop as the gate: a change that breaks those cases should not be pushed to everyone.

**On review.** Shared plugins can go stale quietly, so set a rhythm. Quarterly is a reasonable starting point. Each review looks at what is installed, what is actually being used and what has gone stale. Plugins that nobody runs get retired, and improvements that people have identified get made.

Revised proposal:

> Skill name: sales-customer-renewal-prep
> Owner: Priya Nair
> Testing: evals before every publish
> Review: quarterly